When someone requests more than one page of artwork, Claude has two delivery formats under Anthropic's instructions for canvas art: all pages in the same .pdf, or many .png files. The added pages should follow the lines of the design philosophy behind the piece and still be distinctly different. Without such a request, the output is a single page. The canvas-design skill in the GitHub repository anthropics/skills covers this case under the heading "MULTI-PAGE OPTION".